Jonas knows his quietest engineer had a strong quarter, but the proof is scattered: code in one system, a decisive discussion in another, project outcomes in a third. He wants Claude Cowork's review drafts to show all of it and needs to know which tools to link.

Three connectors, set up under Customize → Connectors in Cowork, supply evidence for engineering performance reviews:

- **GitHub** pulls each report's merged PRs, the reviews they gave and the incidents they responded to over the period.
- **Slack** surfaces the threads where they led, unblocked a teammate or drove a decision.
- **Linear** is optional. It lists the projects and epics they shipped and the cycle outcomes they owned.

Jonas connects GitHub and Slack first. He can add Linear if his team tracks work there, or leave it out.